# Decision guide: real-time or scheduled checks with Claude Tag, based on Carvana's practice

Carvana, the online car retailer, runs Claude Tag, an AI agent that works inside Slack channels, in two modes. Anthropic's Carvana case study describes both.

**When an alert has already fired: real-time investigation.** Claude Tag monitors the Slack channels where production monitoring warnings appear and begins investigating automatically. On Carvana's retail science team, it works out who owns the broken code, tags them, and posts a root-cause analysis in a fixed format that the team requested. The case study reports that alert volume in that channel declined 56%. It attributes the drop to teams addressing recurring root causes with Claude Tag's help instead of clearing the same alerts again and again.

**When a problem can wait: a schedule.** Not every issue has to interrupt an engineer the moment it arises. Some Carvana teams therefore have Claude Tag check pipelines and feature flags once an hour. These runs catch failing pipelines and stale feature flags, and Claude Tag then starts the appropriate follow-up.

**What the schedule offers.** Alex Devkar, Carvana's SVP of Engineering and Analytics, named two advantages of the hourly approach. It costs less than continuous monitoring, and it helps engineers stay focused on higher-priority work.

| Situation at Carvana | Mode | What Claude Tag does |
|---|---|---|
| A production warning lands in Slack | Real time | Investigates, tags the code's owner, posts an analysis |
| Pipelines and feature flags need checking | Hourly | Identifies problems and initiates follow-up |

At the time of the case study, Claude Tag defaulted to the Opus 5 model, which Carvana found very well suited to the range of tasks it ran through the product.